# What carries across a pause: thinking, tool choice, context edits and token counts

With Resumable Messages, a beta feature of the Claude API enabled under the `resumption-2026-10-08` header, one turn can span several requests. A response pauses, returns a resumption token, and a later request sends the token to continue. A pause can leave a content block incomplete. Four other platform features have specific rules in this situation.

**Thinking.** A `thinking` block that was cut off by a pause carries no signature. The signature is delivered once the block completes, so a missing signature on an incomplete block is normal.

**Forced tool use.** The `tool_choice` parameter can force a tool call. Its scope is the whole turn. When the turn resumes, the model that paused is under no obligation to make another call, and code should not expect one forced call per request.

**Context editing.** A request that carries an `available` token, the type returned when a turn pauses and can be resumed, repeats the edits made earlier. Fresh edits happen only after a server tool result. An application that expects a resuming request to edit context right away will see the previous edits again.

**Token counting.** The token counting endpoint accepts the `resumption` parameter. The number it returns includes the incomplete block. Counting doesn't use up the token, which remains usable for the resuming request afterward.

Two of these rules concern the incomplete block: it lacks a signature when it is a `thinking` block, and it is counted. The other two concern continuity: the forced call belongs to the turn, and the earlier edits carry forward.